# Two kinds of automation in the Anthropic C# SDK repository, compared

Two automated processes write to anthropics/anthropic-sdk-csharp, the official C#/.NET SDK for the Claude API: the code generator and release automation. The repository's CLAUDE.md treats their output differently.

| | Code generator | Release automation |
|---|---|---|
| What it produces | Much of the SDK, from the OpenAPI spec | Package versions (`VersionPrefix`, `.release-please-manifest.json`) and `src/*/CHANGELOG.md` |
| What people write alongside it | Helpers, adapters, credentials and platform clients | The root `CHANGELOG.md` index |
| Known hazard | Merge conflicts, and occasional files with LF endings | A commit on `next` outside the release flow breaks the sync |

Generator output is open to contributors. Editing a generated file is safe because fresh output is git-merged with custom changes instead of replacing them. Problems get fixed where they live, and a collision amounts to a merge conflict. Code generation occasionally delivers `.cs` files with LF line endings although `.editorconfig` specifies CRLF. csharpier flags such files and `./scripts/format` corrects them.

Release automation owns the `next` branch, which contributors neither push to nor open pull requests against. PRs go to the default branch, `main` on the public repository. The contents of the root `Anthropic.sln` decide what is built, packed and published. A new package also requires entries in `release-please-config.json` and the manifest, plus a line in the root changelog index.

Unwanted differences can also come from the contributor's side. A branch that has not been rebased onto the current default branch shows dozens of unrelated "changed" files, so the rebase should precede a review request. Editors produce churn of their own that is best reverted before a commit: rewritten `.sln` headers, inserted `this.` qualifiers, editor-specific `.gitignore` entries and whitespace-only diffs.